Claude Fable 5.2 ran Anthropic's 20-issue triage test under three prompt cache settings, one being keep-alive: a 5-minute cache refreshed with periodic `max_tokens: 0` requests. Mean USD cost per session was:

| Schedule | 5-minute | 1-hour | Keep-alive |
| --- | --- | --- | --- |
| No pauses | $2.18 | $2.66 | $2.23 |
| 10% of turns paused | $4.16 | $2.82 | $2.29 |
| Every turn paused 6 minutes | $20.36 | $2.61 | $2.50 |

Among these schedules, the plain 5-minute cache came first only when nothing paused.